Downtime and scrap are priced each time a plant's morning report runs, whether or not a breakdown diagnosis was fed into it. That pricing is Step 5 of the report, and it serves the goal of downtime and scrap cost visibility. Along with OEE visibility and supervisor hours, this goal makes up the stated metrics of `daily-production-report`, the morning-report skill in Anthropic's Claude for Manufacturing plugin.